**The `timeFormat` and `timeZone` settings**

`timeFormat`, labeled "Time format", and `timeZone` are settings that Claude Code gained in version 2.1.257. They govern two displays: the turn-end clock and the timestamps in the transcript view. Four kinds of format are on offer, namely 12-hour, 24-hour, 24-hour UTC, or a strftime pattern, which is a date-and-time format string.